**I thought any free-text box automatically makes a Claude product promptable. Our travel site lets people describe a trip in their own words. Are we stuck with that label?**

A free-text box doesn't decide it alone. Claude Platform classifies offerings built on Claude as promptable or non-promptable, and an offering can be non-promptable even when end customers type requests in their own words, provided its output is limited.

Travel search is a typical example. The end customer describes a trip, such as a beach weekend for two, and gets back only hotels or flights from your inventory. That product is non-promptable because of its limited output. Check what your site actually returns to the traveler, since the example covers inventory results only and a product that works differently must be classified by what its end customers can do.